**My logs show `input: {}` every time Claude starts a tool call in a stream. Is Claude sending no arguments?**

You are logging the input too early. When a `tool_use` content block streams from the Claude Messages API, its first event, `content_block_start`, contains `input: {}`. That empty object is a placeholder and tells you nothing about the arguments Claude chose.

The real input follows as a series of `input_json_delta` events. Each one carries a `partial_json` field holding a string fragment of the JSON. For a `get_weather` tool, the fragments might join into `{"city": "Paris"}`. Concatenate them and parse the result once the block closes, then log that value. This happens whether or not the tool sets `eager_input_streaming`, though with that field on, the joined string might be invalid JSON.